`sendMessageWithButtons` is a helper in the chatbot example of the Zoom plugin, a partner-built Claude plugin in anthropics/knowledge-work-plugins. It attaches buttons to a Zoom chatbot message by adding a body element of `type: 'actions'`. Every entry in that element's `items` has `text`, `value` and `style`, and the style falls back to 'Default' if the caller supplies none.

```javascript
{
  type: 'actions',
  items: buttons.map(btn => ({
    text: btn.text,
    value: btn.value,
    style: btn.style || 'Default'
  }))
}
```